# How to Prepare a Session with the AI Fluency for pK-12 Train the Trainer Kit

The AI Fluency for pK-12 Train the Trainer course on Claude Academy gives an educator the materials to walk a room of colleagues through the same journey as the main course, AI Fluency for pK-12 Educators, in the educator's own voice. These steps match each part of the kit to its job.

1. **Check the prerequisite.** If you have not yet taken AI Fluency for pK-12 Educators, complete it before anything else. The kit is written on the assumption that you have already built your own AI fluency.

2. **Open the workshop deck.** The deck is ready to run, so you are not starting from blank slides.

3. **Toggle on the speaker notes.** The facilitator guide is built into the deck as speaker notes. It gives you talking points slide by slide, along with timing.

4. **Review the grade-band exercises.** The course provides these alongside the deck and the guide as part of what you use to lead your colleagues.

5. **Get the learner workbook ready.** This piece is for your audience: you hand it to the teachers who attend your session.

6. **Deliver it as yourself.** The materials are there so that you can lead the journey in your own voice.

For the full inventory, read the lesson titled "Train the trainer kit", which follows the course introduction. It lays out everything included and how to use it.